Turning off a recurring status job once webhooks are running leaves a gap for a platform that offers Enterprise Frontier Safeguards (EFS). Some changes produce no event. Meanwhile a customer's approval can be withdrawn by Anthropic, after which their requests can be refused in a workspace that has EFS on, and waiting for those failures is the slower way to find out. So the job stays: it reads `programs.efs` (`Programs.Efs` in C# and Go) from every customer's user profile, alongside the status change events.